**Q: Does an older self-hosted Claude Managed Agents release just ignore a multiagent type that it doesn't recognize? We set up agents with the newer type on 0.20.0.**

It doesn't ignore it harmlessly. If an agent's `multiagent` type is still `multiagent_20261001`, the old release refuses that agent's sessions or drops its subagents. Fix each affected agent while 0.20.0 is running, before you redeploy. The fix depends on the agent:

- An agent with subagents needs its `multiagent` type changed to `coordinator`.
- An agent without subagents needs `multiagent` removed altogether, rather than switched to `coordinator`.